**My MCP server can tell there are more autocomplete matches than it returned, but counting them all would be a pain. Is there some way to say "there's more" without giving a number?**

Yes, set `hasMore`. In the Model Context Protocol (MCP) 2026-07-28 schema, the `CompleteResult` that a server returns for `completion/complete` has an optional boolean at `completion.hasMore`. It indicates whether additional completion options exist beyond those in the current response, even if the exact total is unknown. Because the numeric `total` field is optional too, you can omit it:

```json
{
  "resultType": "complete",
  "completion": {
    "values": ["python", "pytorch", "pyside"],
    "hasMore": true
  }
}
```

A value of `false` says that there are no options beyond the ones sent.